A first-year analyst has the Investment Banking plugin from Anthropic's anthropics/financial-services repository installed. His manager has asked for a note telling buyers how to submit offers, and he wonders what to type so that the right drafting instructions get used.

There are two routes. The plugin's process-letter skill, which drafts letters for sell-side M&A processes, lists six trigger phrases: "process letter", "bid instructions", "IOI letter", "bid procedures", "final round letter" and "management meeting invite". IOI stands for indication of interest, a buyer's first-round submission. A request such as "draft the bid instructions for our deal" contains one of those phrases.

The second route is the plugin's command for bid instructions and process correspondence:

```
/process-letter [deal]
```

He replaces `[deal]` with the deal he is working on.